**Helm chart `tunnel` `3.0.0`: published digest**

`tunnel` `3.0.0` was the Helm chart that gave its version number to release 3.0.0 of the Claude Enterprise MCP tunnel stack. Released on December 15, 2026, it had its own digest, separate from those of the proxy image and the tunnel client image:

```text
sha256:0a37c8cdadc366611c92db24d0c13bb616484d036acf7454b1d275fe9d92aa17
```